**Granting one MCP server without loosening other safety prompts**

Letting a Claude Agent SDK agent use a single MCP (Model Context Protocol) server doesn't require changing the permission mode. The `"acceptEdits"` mode wouldn't help, because its auto-approval stops at file edits and filesystem Bash commands. The `"bypassPermissions"` mode would work but goes too far, switching off most other safety prompts along the way. The narrow choice is a wildcard in `allowedTools` (`allowed_tools` in Python), which approves the wanted server's tools and leaves everything else alone.

```python
allowed_tools=["mcp__filesystem__*"]  # Python
```